**Q: `onVideoCanvasSubscribeFail` fired with reason 3. Zoom Video SDK, Windows. Meaning?**

Value 3 is `ZoomVideoSDKSubscribeFailReason_HasSubscribeExceededLimit`. In the Zoom Video SDK for Windows, that callback reports why a canvas subscription failed using the `ZoomVideoSDKSubscribeFailReason` enum. The Windows reference in the partner-built Zoom plugin (anthropics/knowledge-work-plugins) gives seven values, numbered 0 through 6:

```cpp
enum ZoomVideoSDKSubscribeFailReason {
    ZoomVideoSDKSubscribeFailReason_None = 0,
    ZoomVideoSDKSubscribeFailReason_HasSubscribe1080POr720P = 1,
    ZoomVideoSDKSubscribeFailReason_HasSubscribeTwo720P = 2,
    ZoomVideoSDKSubscribeFailReason_HasSubscribeExceededLimit = 3,
    ZoomVideoSDKSubscribeFailReason_HasSubscribeTwoShare = 4,
    ZoomVideoSDKSubscribeFailReason_HasSubscribeVideo1080POr720PAndOneShare = 5,
    ZoomVideoSDKSubscribeFailReason_TooFrequentCall = 6
};
```

Values 1 to 5 all start with `HasSubscribe` after the shared prefix, 0 is `None`, and 6 is `TooFrequentCall`. These reasons are a separate list from the general SDK error codes such as Wrong_Usage or Internal_Error, so match the number against this enum.